A dashboard-building assistant scored 4 out of 10 on one test run, and nobody can tell why the grader marked it down, which model answered, how long it took or what the dashboard looked like. Those details sit in four separate logs.

A `RepResult`, the record of one run in the hillclimb state schema (v2) behind hillclimb eval reports, has an optional field for each. `explanation` maps each metric id to the judge's rationale string. `model` is the id of the model that produced the rep, taken from the response. `perf` maps perf field ids, such as `latency_s` and `out_tokens`, to numbers. `attachment` is a relative path to a per-rep output screenshot.

```json
{
  "scores": { "layout": 4 },
  "explanation": { "layout": "The legend covers the chart." },
  "perf": { "latency_s": 12.4, "out_tokens": 950 },
  "attachment": "shots/sales-rep0.png"
}
```

The adapter adds `model` by copying the id from the response.